The outbound web identity federation setting must be turned on in an AWS account before that account sends its first request to Claude Platform on AWS. Each account that has not used the platform does this once. If the step is skipped, the failure is total: every request comes back with a federation error. Amazon Bedrock has no equivalent requirement, which makes the step a pitfall during migration.